**Q: New to this. When I ask the Claude API for one RBAC role and it works, what do I get back?**

A successful call to Get RBAC Role (`GET /v1/organizations/rbac_roles/{rbac_role_id}`) responds with HTTP 200 and an `RBACRole` object describing the role. A sample response has six fields: `id`, `created_at`, `display_name`, `source`, `type` and `updated_at`.

```json
{
  "id": "rbac_role_016J8xVtKpDq3Wy9ZmN2hR4s",
  "created_at": "2024-10-30T23:58:27.427722Z",
  "display_name": "Project Editor",
  "source": {
    "type": "built_in"
  },
  "type": "rbac_role",
  "updated_at": "2024-10-30T23:58:27.427722Z"
}
```

Notice that in this sample `source` is a nested object, while the other five values are strings. You can only make this call from a Claude Enterprise organization, since the RBAC Roles API is restricted to those.